Three tokens sit in one credential store at a car-wash franchise: one for bookings, one for loyalty points and one for soap reordering. The developer wonders where to write the table that says which token belongs to which service.

Claude Managed Agents (beta) needs no such table, because it picks credentials for Model Context Protocol (MCP) servers by URL. A vault is a collection of credentials registered once and referenced by ID. For each server in the agent's `mcp_servers` array, the platform compares the declared `url` with the `mcp_server_url` of the vault's credentials. Both are normalized first: scheme and host are lowercased, and default ports and trailing slashes are stripped. A credential saved for `HTTPS://Booking.example.com/mcp/` therefore serves a server declared as `https://booking.example.com/mcp`. When nothing matches, the connection is attempted unauthenticated. Amazon Bedrock differs, since AgentCore Gateways replace server URLs there.